Every night, a school district's help desk wants to summarize the day's support tickets, each sent with the same long block of instructions. The developer's estimate multiplies tokens by the headline rate, and she suspects there are cheaper rates for repeated text and bulk jobs.

Both kinds of rate appear on Claude's Pricing page, https://platform.claude.com/docs/en/about-claude/pricing. That page is the full price list, and it includes the batch discounts and the prompt caching rates.

For Claude Opus 5, the base price is $5 per million input tokens and $25 per million output tokens. The Batch API takes 50% off input and output. A cache read costs $0.50 per million tokens, a 5-minute cache write $6.25, and a 1-hour cache write $10. Cache-read pricing varies between models, so if she switches models she should look up the new rate there.